**When a Python MCP server answers `403`**

A `403` challenge from a Model Context Protocol (MCP) server on the Python SDK is the response to a token that lacks a scope the server demands. A scope is a permission name carried by the token, such as `mcp:tools`. If the server demands `mcp:tools` and the token was issued without it, the request is refused this way. The demanded scopes are configured as a list under the `required_scopes` key of `AuthSettings`:

```python
"required_scopes": ["mcp:tools"],
```